**Q: Am I right that in the Claude Certification Program you begin at the foundation level and move up to professional from there?**

A: That is right. Anthropic says that every path to getting credentialed in the Claude Certification Program starts with a foundation-level certification and advances to the professional level. As of the July 23, 2026 announcement, three of the four credentials carried the Foundations name (Associate, Developer and Architect), and one, Claude Certified Architect: Professional, was the advanced credential. Completed certifications are recognized with partner badges, which Anthropic describes as showing demonstrated expertise in a specific product area.